Someone looking for structured learning material on how people and AI agents can work together as a team can find it on Claude Academy. The relevant course is marked as beta, and the label is part of its name: "Building effective human-agent teams (beta)". A learner browsing the Academy's courses should look for that exact title.